**A credential allows a host that the network policy blocks**

In Claude Managed Agents (beta, Claude API), a credential of the `environment_variable` kind can name hosts under `auth.networking.allowed_hosts`. If one of those hosts is not permitted by the network policy of the environment, the session emits a `session.error` event. To locate the credential at fault, read `vault_id` for the vault that holds it and `credential_id` for the credential itself; `message` and `retry_status` are present as well. The `error.type` that identifies this situation is `credential_host_unreachable_error`.